The git credential helper must hold a token for the host when Claude Code clones a plugin marketplace over authenticated HTTPS. On GitHub, set that up with:

```shell
gh auth login
gh auth setup-git
```

For any other host, store a personal access token in the helper. To test the result, unset `GIT_ASKPASS` in your terminal and run:

```shell
git -c core.askPass= ls-remote <url>
```

Rerun the marketplace add or update once that command succeeds without a prompt.